`claude_code.session.count` is the OpenTelemetry metric that Claude Code emits when a session starts, and it should not be read as a number of active users. It rises without any new active user in two situations: one person starts many sessions, or a session receives no prompt at all. Counting distinct `user.account_uuid` values on `claude_code.user_prompt` events is the way to compare active users, though that ID is missing from sessions with no Claude account and doesn't identify people in Claude Tag channel sessions.